Resuming a long-idle session on Docker Compose can bring a surprise: the notes and build output the agent wrote earlier are missing, while its repositories are present as newly made clones. In self-hosted Claude Managed Agents, this is the result when a session continues after the stack has removed its `/workspace` volume. Only the repositories are restored, and every other file is gone.